**The context cost of Claude Code hooks**

Hooks in Claude Code have a low context cost. A hook is a handler that fires on a lifecycle event, and its configuration or instruction lives outside the main context window. For command, http and `mcp_tool` hooks, the harness runs the handler itself. For prompt and agent hooks, the harness makes model calls in separate windows. Anthropic explained this in its June 18, 2026 article "Steering Claude Code," describing hooks as code the harness runs rather than instructions loaded into Claude's context.